**Dictating in my native language gives nonsense text**

*New to Claude Code. I enabled voice dictation with `/voice` and spoke in my native language, which isn't English. I assumed it would just follow whatever I spoke, but the transcript is garbled. Bad mic?*

The language setting is the thing to fix. Voice dictation in Claude Code starts out set to English, so if you speak another language, select it in `/config` before you record. That is the remedy both for garbled transcripts and for text that comes out in the wrong language. You can check the current value when you enable dictation, because `/voice` prints it:

```
/voice
Turned on voice mode (hold). Hold space to record. Dictation language: en (/config to change).
```